**I work on a Mac. Can the Claude Code desktop app point a session at a remote machine, or is that a Linux-only thing?**

You can do it from a Mac. The redesign that Anthropic released on April 14, 2026 extended SSH support in the Claude Code desktop app to Mac alongside Linux. As a result, you can point sessions at remote machines from either platform. The other options for where a session runs remained in place after the redesign: you can still run Claude Code sessions locally or in the cloud.